**We still use the Docker Compose file from the MCP tunnels research preview. Can I just swap in newer images?**

No. A Claude Enterprise tunnel that runs the research preview's Docker Compose file, or Helm chart 2 or earlier, gets replaced with a new tunnel. It can't be upgraded in place. You can confirm this case in **Organization settings > Tunnels**, where the tunnel's page shows the banner "This is a beta tunnel".

Let the banner or token decide your path, and ignore the **Beta** badge for that choice. This applies to the beta banner and equally to pages showing "Use connect tokens for this tunnel" or a **Beta token**. Complete the research-preview upgrade checks before you start.